Keeping Anthropic's own retention policy while reaching Claude through AWS is possible on only one of the two AWS routes. That route treats data the way the first-party Claude API does, lets customers request zero data retention (Legacy ZDR), and offers HIPAA readiness with its own documented requirements. Its name is Claude Platform on AWS. The other route makes the cloud provider the data processor and is governed by its own retention and compliance policies; that one is Amazon Bedrock.